The zoom-rest-api, rtms and webhooks skills are the three that the partner-built Zoom plugin's RTMS bot guide, in Anthropic's knowledge-work-plugins repository, lists under "Skills Required" for a Real-Time Media Streams bot. zoom-rest-api triggers the RTMS start and is optional, because RTMS can also be started manually. rtms covers the WebSocket connection and media processing. webhooks handles receiving the `meeting.rtms_started` event.